# Memo to a finance team: how the usage-jump list is produced

Each week you receive a list of Claude Enterprise members whose spend rose sharply. This memo describes where those names come from.

The data comes from the cost endpoint of the Usage and Cost Analytics API, which reports the organization's spend over a date range and can group it by member. Our Python SDK job calls `client.beta.organization.analytics.cost.list(...)` for the trailing 2 weeks. It sets `starting_at` and `ending_at`, asks for daily buckets with `time_bucket_width="1d"`, and passes `actor_types=["user_actor"]`, `group_by=["actor"]` and `limit=1000`. A member gets a row for every day with usage, and the job reads all pages before calculating anything.

Rows are then grouped by `group.actor.user_id`. The most recent 7 days form one total and the 7 days before them form another. A name reaches the list when the recent total exceeds the earlier one by a multiple that we choose, currently three. Someone who spent $40 and then $150 is listed, while someone who went from $40 to $90 is not. Recent cost can still change and the last day might be partial, so the job sets both dates 1 day earlier.

For each listed member, `GET /v1/organizations/spend_limits/effective` in the Spend Limits API shows the limit that applies. We then either change the cap with `POST /v1/organizations/spend_limits` or contact the person.

One Enterprise Admin API key covers both APIs. The primary owner chose its scopes at creation: `read:analytics` for the cost endpoint, `read:spend_limits` for reading limits and `write:spend_limits` for changing them. The Spend Limits API serves Claude Enterprise organizations only, not Claude Platform (Claude Console) organizations.